Should a settings form reject any experimental-feature name that doesn't end in a date? Anneke de Vries is adding input validation to the admin panel of a library cataloguing assistant and has noticed that the names look alike.

They do follow a convention. Claude API betas, the experimental features enabled through the `anthropic-beta` header, are typically named `feature-name-YYYY-MM-DD`. A hyphenated feature name comes first, then the date that the beta was released, ordered year, month, day. `mcp-tunnels-2026-06-22` is an example.

The pattern is typical, not guaranteed, so a soft warning suits her form better than a hard rejection. Matching the pattern also doesn't make a name valid. The value to enter is always the exact name in the feature's documentation, and the Claude API answers an invalid one with a `400` error.